# Troubleshooting: missing methods and wrong arguments on Managed Agents session threads and resources (Python SDK, beta)

Threads and resources are nested under a Managed Agents session in the Anthropic Python SDK, at `client.beta.sessions.threads` and `client.beta.sessions.resources`.

**"I can't find `resources.create`."** Use `client.beta.sessions.resources.add(session_id, **params)`. It sends a POST to `/v1/sessions/{session_id}/resources`, and the result is a `BetaManagedAgentsFileResource`. You can see a session's resources with `resources.list(session_id, **params)`, whose return type is `SyncPageCursor[BetaManagedAgentsSessionResource]`.

**"I can't find `threads.create`, `threads.update` or `threads.delete`."** The threads namespace lists none of them. It offers `retrieve(thread_id, *, session_id)`, `list(session_id, **params)` and `archive(thread_id, *, session_id)`, which deal in `BetaManagedAgentsSessionThread` objects under `/v1/sessions/{session_id}/threads`.

**"I can't find `threads.events.send`."** Thread events have only `list` and `stream`. A `send` method exists at the session level, on `client.beta.sessions.events`.

**"My hand-built thread stream URL doesn't match the SDK's."** `threads.events.stream(thread_id, *, session_id, **params)` requests `/v1/sessions/{session_id}/threads/{thread_id}/stream`, with no `events` segment, and returns `BetaManagedAgentsStreamSessionThreadEvents`. The `list` method is the one that uses `/v1/sessions/{session_id}/threads/{thread_id}/events`.

**"Python rejects my two positional IDs."** Methods on one thread or one resource take that item's ID first, and `session_id` must be passed by keyword. Collection methods take `session_id` positionally.

```python
# Wrong: URL order, both positional
client.beta.sessions.threads.retrieve(session_id, thread_id)

# Right
client.beta.sessions.threads.retrieve(thread_id, session_id=session_id)
client.beta.sessions.resources.list(session_id)
```

Environment work items under `client.beta.environments.work` follow this convention as well, with `environment_id` as the parent.